**I've got a job too large for one context window, and parts of it need to keep going side by side. More subagents in Claude Code, right?**

Separate sessions are the better fit for that job. Subagents work within a single Claude Code session, and their results return to the main conversation, where many detailed reports can consume significant context.

For work that needs to keep running in parallel, or that won't fit in one context window, run it in separate sessions and let Claude pass findings between them. Parallel subagents remain useful for independent investigations whose results Claude can gather and synthesize in one conversation.